**How to limit Claude to approved Slack channels with the Claude Tag API**

Claude Tag settings control whether Claude is on in Slack and how it behaves. The Claude Tag API, which changes those settings, is in beta and available to Claude Enterprise organizations only. Any member can invite Claude to a public channel, so an approval process needs two parts: Claude on in each approved channel, and off by default.

Start with the approved channels, because switching off the default also switches Claude off in channels that are in use.

For each approved channel:

1. Set up the channel with `enabled` set to `true` (the field is `Enabled` in C# and Go). A channel that is already set up keeps its other settings.
2. Immediately attach each Bundle that the channel needs. A Bundle is a named set of access, and attaching it right away gives the channel's first session its tools.

Then, one time only:

1. If Claude Tag read-only mode is on, ask an organization owner to turn it off.
2. Ask the owner to turn off **Enable Claude Tag in Slack**, the default found on the **Slack** page of Claude Tag settings in claude.ai.
3. Ask the owner to turn on read-only mode, so that people can't turn Claude on by hand.
4. Audit every channel and workspace. Wherever a workspace or an unapproved channel stores `enabled` as `true`, clear it by setting it to `null`, which makes it inherit the value again.